**Replacing a home-made cost spreadsheet**

The developer of a travel itinerary planner logs token counts from the app and pastes them into a spreadsheet every Friday to estimate cost. Some weeks the logs have gaps. The planner uses Claude Models on Google Cloud (Anthropic managed), the Anthropic-run Claude API reached through a Google Cloud project.

The platform already provides this data. For a quick look, the developer opens the **Usage** and **Cost** pages in the Claude Console. For an automated weekly report, code can query the Usage and Cost Analytics API, which is in beta.

Two conditions apply to the API route on this offering. The usage and cost endpoints use the base URL without the workspace. Of the three predefined IAM roles, only `roles/claude.admin` allows the usage and cost calls. The charges themselves appear on the Google Cloud bill.